# Annotated listing: a Python worker that allows parallel threads

The program below serves a `self_hosted` environment for Claude Managed Agents (beta) with the Python SDK.

```python
import asyncio
import contextlib
import os
import signal
from anthropic import AsyncAnthropic, beta_async_tool
from anthropic.lib.environments import EnvironmentWorker
from anthropic.lib.tools.agent_toolset import beta_bash_tool


@beta_async_tool  # A
async def get_order_status(order_id: str) -> str:
    """Look up an order in the internal fulfillment system by order ID."""
    return f"Order {order_id}: shipped"


async def main() -> None:
    environment_key = os.environ["ANTHROPIC_ENVIRONMENT_KEY"]  # B
    environment_id = os.environ["ANTHROPIC_ENVIRONMENT_ID"]
    async with AsyncAnthropic(auth_token=environment_key) as client:
        worker = EnvironmentWorker(
            client,
            environment_id=environment_id,
            environment_key=environment_key,
            tools=lambda env: [beta_bash_tool(env), get_order_status],  # C
            max_concurrent_calls=4,  # D
        )
        task = asyncio.create_task(worker.run())  # E
        loop = asyncio.get_running_loop()
        for signum in (signal.SIGINT, signal.SIGTERM):
            loop.add_signal_handler(signum, task.cancel)
        with contextlib.suppress(asyncio.CancelledError):
            await task


asyncio.run(main())
```

**A.** The decorator turns an async function into a custom tool.

**B.** The calling code reads both variables. The key then goes to two places: the client's `auth_token` and the worker's `environment_key`.

**C.** `tools` is a factory whose argument is the session's `AgentToolContext`. Left out, it defaults to the standard agent toolset. Once supplied, its list is the whole offering: this worker answers bash and `get_order_status` and no other tool.

**D.** The default is 1, and `None` removes the cap. At 4, calls from different session threads can overlap, so `get_order_status` must be safe to call concurrently. One thread's calls still run in sequence, except in a session with async tools. There, only calls to the same built-in tool run one at a time, and `write` and `edit` count as a single tool.

**E.** Wrapping `run()` in a task gives `SIGINT` and `SIGTERM` something to cancel. Suppressing `asyncio.CancelledError` keeps that cancellation from escaping `main()`.